# Customer-managed keys on Claude Platform: an overview

A customer-managed key (CMEK) is an encryption key that stays in your own key management service while Anthropic uses it to encrypt your data. Three services are supported: AWS KMS, Google Cloud KMS, and Azure Key Vault. Because you hold the key, you can withdraw it. Anthropic loses the ability to decrypt the data that the key protects within about an hour after you disable it.

The unit of configuration is the workspace. A key is attached in the Claude Console, once for every workspace that is going to use it, and the person attaching it must be an Organization Admin. Claude Models on Google Cloud (Anthropic managed) uses a different permission: there, the required role is `roles/claude.admin`.

Holding the right role isn't enough, because the organization itself must first have access to customer-managed keys. Three routes lead there:

1. Enterprise Frontier Safeguards (EFS), through the access step of the EFS setup process for Claude Platform.
2. Your Anthropic account team, if you want customer-managed keys without EFS.
3. An application for Enterprise Data Controls.

Organizations taking the first route should know that EFS is in beta. Its availability is governed by your agreement with Anthropic, examples being the Internal use only terms, the Commercial Terms of Service (https://www.anthropic.com/legal/commercial-terms), and the Service Specific Terms (https://www.anthropic.com/legal/service-specific-terms).